**How `bump-plugin-shas` refreshes plugin pins**

A plugin marketplace file, `marketplace.json`, can list external plugins that live in other repositories, pinned to a commit through a `sha` value. `bump-plugin-shas` is a composite GitHub Action in the anthropics/claude-plugins-community repository that refreshes those pins nightly without using a bot. It is the companion to the `validate-plugins` action.

A run has four stages.

1. **Resolve.** For each external entry the action finds the upstream tracking target and compares it with the pinned `sha`. By default the target comes from `git ls-remote <url> HEAD`. For entries flagged `releases-only` in the JSON file named by the `tracking-config` input, the target is the commit of the latest published GitHub release.
2. **Validate.** An entry whose pin is behind its target is stale. The action clones each stale plugin at the new SHA and runs `claude plugin validate` on it, which is the same check that step 30 of `validate-plugins` would run. The `max-bumps` input caps how many stale entries are handled, with a default of 20 per run.
3. **Update.** Entries that pass get their new SHA in `marketplace.json`. Entries that fail validation are skipped and listed in the run summary.
4. **Propose.** All passing bumps are committed to `pr-branch`, which defaults to `bump/plugin-shas`, and pushed. The action then opens or updates a single pull request, and the body of that pull request links back to the workflow run as the validation evidence. The `base-branch` input defaults to the repository's default branch.